`mcp-proxy.anthropic.com` and `bridge.claudeusercontent.com` are conditional entries on the Anthropic API (1P) allowlist for the Claude for M365 add-in, the list for organizations that sign in with Claude accounts and send inference to `api.anthropic.com`. `mcp-proxy.anthropic.com` is the proxy for MCP connector tool calls and is required if the organization uses MCP connectors. `bridge.claudeusercontent.com` is the WebSocket bridge for the work across apps feature and is required if the organization uses that feature.